**Indirect prompt injection through async tool output**

Indirect prompt injection is an attempt to redirect an agent through text that an attacker can influence. In Claude Managed Agents (beta, header `managed-agents-2026-04-01`) with async tools, a tool's result can carry outside text such as a ticket, an email, or a fetched page, and the script that made the call can pass it to the agent. While a call is open, the agent might also mistake such text for that call's result. Treat tool output as untrusted, and don't rely on the agent's reading of a result to hold back a risky step.